An online tutoring company wants one allow-or-deny gate for all its Claude use. The developer's diagram shows staff on Claude Enterprise, a homework helper that calls the API through a Claude Platform organization, and experiments on Amazon Bedrock and Google Cloud.

Inference hooks provide such a gate, sending governed prompts to the organization's AI security server before inference, but only for the first box. The feature is available to Claude Enterprise organizations. Claude Platform organizations, meaning API access through the Platform, are out of scope, so the homework helper's requests won't reach the server. Hooks are also not available on Amazon Bedrock or Google Cloud.

Even for staff traffic, the developer may not be able to switch it on alone. Configuration requires the `organization:manage` permission in claude.ai, and only the Owner and Primary owner roles hold it.